A meeting labeled "Limited Data" in a weekly briefing is one for which Common Room returned little about the account or the attendees. Its entry holds only the returned data and any web findings, along with a statement of what is missing, which lets the rep check before the call. The template is not padded out, because each fact has to originate in a tool call. These instructions to Claude come from the Common Room plugin's weekly-prep-brief skill.